**Isn't Claude's OpenTelemetry export still a beta, and only on the first-party API? We call Claude through AWS.**

Neither is the case. OpenTelemetry export, which sends traces of Messages API requests and Managed Agents sessions to your observability platform, has stable status. It is stable on three platforms:

- Claude API
- Claude Platform on AWS
- Claude Models on Google Cloud (Anthropic managed)

If your AWS access is through Claude Platform on AWS, you are covered. Sign in to the Claude Console through the AWS Console, then add a destination, the setting that gives the API your OTLP endpoint and the means to authenticate with it.